**Q: Sign in with Claude: exact clicks to submit for review?**

In the Claude Console (the feature is in beta):

1. Save pending edits on the OAuth app's tabs. The Console won't let you publish with unsaved changes.
2. Click **Submit for review** on the app's page.
3. If **Prove your domain** appears, add the TXT record it gives you at your DNS manager, click **Check**, and click **Continue** once the domain reads **Proven**.
4. If **Include your connectors** appears, read Anthropic's guidance on submitting connectors with the app's review before selecting any.
5. If a terms checkbox appears, select it.
6. Click **Submit for review** in the dialog.

Steps 3 through 5 apply only when the dialog displays them.